Before quoting a client, an agency producer wants today's price for a five-second generated clip and the model's current listing, not figures copied from old notes. The QuickDesign CLI (@quickdesign/cli) can report both for Kling 3 Pro, and the QuickDesign skill lists two commands under its live hard facts:

```bash
quickdesign cost kling-3-pro -d 5
quickdesign video models | jq '.data[] | select(.slug=="kling-3-pro")'
```

The first returns the cost of Kling 3 Pro at a given duration; `-d 5` asks about five seconds, and he can change the number for another length. The second lists the video models and pipes the JSON through `jq`, a JSON filter, keeping only the entry whose `slug` equals `kling-3-pro`. Running both gives him the live cost and the live model entry to base his quote on.